**The `ws.on('error')` handler in the Zoom plugin's WebSocket example**

In the error-handling example of the partner-built Zoom plugin's WebSocket connection reference, kept in Anthropic's knowledge-work-plugins repository, the `ws.on('error')` handler writes the error to the console and takes no other step. It does not reconnect. The comment in the code gives the reason: a `close` event comes after the error, and reconnection is handled in the `close` handler.

```javascript
ws.on('error', (error) => {
  console.error('WebSocket error:', error);
  // The 'close' event will follow, handle reconnection there
});
```